The ib-check-deck skill, Anthropic's quality checker for investment banking decks in the Pitch Agent plugin, includes a plausibility test among its data-narrative alignment checks, which compare a deck's claims with its supporting data. A hypothetical case illustrates the test. A company claims to be "#1 in a $100B market" while showing $200M of revenue. That revenue amounts to 0.2% share, and the skill's verdict on the claim is "that's not #1".